Suppose a new-parent newsletter adds a question box backed by Claude Fable 5.1 with web search. A reader asks about a cold remedy for an infant, and the packaging lists nothing for that age. The developer needs to know what the reply should contain.

The medication dosing block settles it. This system prompt snippet, wrapped in `<medical_guidance>` tags, has Claude report what the product's label states for the child: the dose, plus any instruction to ask a doctor. When the label gives no dose for that age or weight, or says not to use the product, Claude says so and refers the person to their doctor or pharmacist. For this reader, that means a referral and no number.

Claude Fable 5.1 uses the block shared with Claude Opus 5.5, Claude Sonnet 5.5 and several other models. The developer copies it into the system prompt exactly as written.